A nightly job that collects usage and cost figures from Claude Models on Google Cloud (Anthropic managed) needs the right role, URL, and API. If it runs under a predefined IAM role, that role must be `roles/claude.admin`, because the other two predefined roles don't allow these calls. Its requests go to the base URL without the workspace. For the API, it can use the Usage and Cost Analytics API (beta), or the legacy Usage and Cost API, which is limited here to the usage endpoint.